# Building blocks for multi-agent work in Claude Code, February 2026

Claude Code can run more than one agent in a session. An agent is described by a definition whose frontmatter, the block of fields at the top, sets its options. A hook is user-configured logic that runs when a named event occurs. Two February 2026 releases extended both mechanisms.

**Limiting delegation.** Version 2.1.33 (February 6, 2026) let an agent's author restrict which sub-agents that agent can spawn. The restriction is written with `Task(agent_type)` syntax inside the agent's "tools" frontmatter.

**Remembering across runs.** A `memory` frontmatter field arrived in the same release. It gave agents persistent memory in one of three scopes: `user`, `project` or `local`.

**Reacting to events.** Release 2.1.33 also introduced two hook events meant for multi-agent workflows, `TeammateIdle` and `TaskCompleted`. Twelve days later, 2.1.47 (February 18, 2026) enriched two other events: the inputs of Stop and SubagentStop hooks gained a `last_assistant_message` field holding the text of the final assistant response. A hook that wanted to see how a sub-agent concluded no longer had to parse transcript files.

**Stopping agents.** Before 2.1.47, a double press of ESC killed background agents. That release moved the job to `ctrl+f`, which killed all of them, and left background agents running when the user pressed ESC to cancel the main thread. Cancelling the foreground work and ending the background work thus became separate actions. Version 2.1.49 (February 19, 2026) listed the Ctrl+F keybinding with a two-press confirmation.

Each of these features depends on the installed version, which `claude --version` prints.